**Error C2259 on a Zoom SDK listener**

C2259, "cannot instantiate abstract class", is a compiler error covered in the troubleshooting advice of the Zoom plugin's Windows Meeting SDK guide (`anthropics/knowledge-work-plugins`). On a listener such as `AuthServiceEventListener`, the guide says it means one or more pure virtual method implementations are missing. The notes printed beneath the error list which methods those are.

```
error C2259: 'AuthServiceEventListener': cannot instantiate abstract class
note: due to following members:
'void IAuthServiceEvent::onNotificationServiceStatus(...)': is abstract
```